An internal tools administrator has a small web service that knows each project's status. He plans to have Claude Code post to it directly whenever someone opens a session, as it already does for other events.

That plan needs a change. Claude Code hooks in general can be shell commands, HTTP endpoints, MCP tool calls, LLM prompts, or subagents. The `SessionStart` event, which runs when a session starts or resumes, accepts only two of these:

* `type: "command"`, a shell command that receives the event's JSON on stdin
* `type: "mcp_tool"`, a call to an MCP tool

HTTP, prompt, and subagent hooks are not supported for `SessionStart`. The administrator can write a `type: "command"` hook whose own script fetches the status and prints it, since Claude Code adds a `SessionStart` hook's plain-text stdout to Claude's context.